Someone who works from a shared mailbox, or who opens a colleague's mailbox as a delegate, cannot rely on Claude to sort through that mail. Both mailbox types are unsupported in Claude for Outlook. Search, triage, and moving mail in this Outlook add-in are confined to the mailbox that belongs to the person using it.